**Q: New to this. How should I decide what my agents can touch, at the simplest level?**

Start with role-based access control (RBAC) and deny-by-default, the Foundation-tier permission model in Anthropic's guide "Zero Trust for AI agents". Foundation is the guide's minimum viable tier. You define roles that match your agents' functions, assign each role the minimum permissions it requires, and block all access that has not been explicitly granted. The guide's example is an email-drafting agent: it needs email permissions, not access to the finance department file share. The guide also says to treat RBAC with deny-by-default as "a starting posture, not a destination."